A weekly chart at a crossword publisher is meant to show how often Anthropic uses the company's Google Cloud encryption key, which backs a Claude-based clue writer. The chart pulls from Cloud Logging, and its developer assumed the entries would simply be there.

They are not there by default. With customer-managed encryption keys (CMEK), where Claude uses a key that the customer creates in Google Cloud KMS, Cloud Logging records Anthropic's use of the key only when Cloud KMS Data Access audit logs are enabled, and Google Cloud leaves those logs off until someone turns them on. Two log types matter: Data Read and Data Write. Both belong on the list of Google Cloud prerequisites, so the developer should switch them on for Cloud KMS before starting CMEK setup, ahead of creating the key and granting Anthropic access to it.